**Q: What actually differs between the below, at and above science worksheets in k12-lesson-differentiation?**

In Anthropic's `k12-lesson-differentiation` skill, the three tiers share the investigation and differ in support and extension. The Below worksheet has the same phenomenon and investigation as the At worksheet, with embedded scaffolds that fade from task to task. These include a structured observation sheet, a partial model template and a CER (Claim, Evidence, Reasoning) sentence support at header level. The At worksheet is the source lesson's worksheet, preserved or lightly reformatted, with a standard CER prompt. The Above worksheet keeps the same investigation and adds an extension prompt, and its CER task comes with a counter-argument or rebuttal prompt.